A veterinary practice runs a Claude-based intake assistant that asks pet owners about symptoms. Its engineer is writing a checklist of what each test-run folder must hold and does not know whether the original version and the revised ones need the same files.

They don't. The eval report builder in the claude-api skill reads one directory per variant (a tested version of the app), and its files fall into three groups:

- **Every variant, including `baseline`:** `results.jsonl` with per-case scores, perf and tags, plus `traces/<id>_rep<k>.json` transcripts.
- **Non-baseline variants only (`v1`, `v2`, ...):** `change.md`, `change.patch`, and a `<name>.before.<ext>` plus `<name>.<ext>` snapshot pair for each edited file.
- **Optional:** `summary.json`, which falls back to the first line of `change.md` when absent.

The checklist matters because missing non-baseline files raise no error. The report builds with its Harness Changes panel empty.